"Model deprecations" (https://platform.claude.com/docs/en/about-claude/model-deprecations) is the Claude Platform page that covers all Claude models and reports two things about them: their lifecycle status and their retirement commitments. Claude Opus 4.8 shows what these two kinds of information look like. Its status is Active (legacy), and its retirement is committed to come no sooner than May 28, 2027, one year after its release on May 28, 2026.